**Worked example: an allowlist inside a `limited` network**

A team builds a documentation helper on Claude Managed Agents. Its `web_fetch` tool should reach only the docs site, so the toolset entry uses `allowed_domains`, the list of the only hosts a tool can reach. Its counterpart, `blocked_domains`, lists hosts that are off limits. (In Java and PHP the fields are `allowedDomains` and `blockedDomains`; in C# and Go, `AllowedDomains` and `BlockedDomains`.) As a Python SDK value in `tools`:

```python
{
    "type": "agent_toolset_20260401",
    "configs": [
        {"name": "web_fetch", "allowed_domains": ["docs.example.com"]},
    ],
}
```

**Creating the session.** The team's cloud environment uses `limited` networking with `allowed_hosts` set to `["example.com"]`. In such an environment, session create and update check the tool's `allowed_domains` against `allowed_hosts`. This request fails with a 400 error, because an `allowed_hosts` item matches one exact host unless it begins with `*.`. Changing the environment's list to `["*.example.com"]` or `["docs.example.com"]` resolves it.

**Running the session.** The tool's own list matches by a different rule: a domain covers itself and its subdomains, and letter case is disregarded. A fetch from `docs.example.com` is allowed. Fetches from `api.example.com` or `example.com` are not, since a subdomain item reaches neither siblings nor parent. Listing `www.example.com` would likewise miss the bare domain.

**What the team sees.** For the `api.example.com` URL, the agent gets an error result. The `agent.tool_result` event shows `is_error: true`, with `url_not_allowed` named in its content. Had the same list been set on `web_search`, results from that host would simply be absent.